On hotel Wi-Fi, a sales manager finds that Claude Desktop hasn't picked up her company settings, yet the network trace she sends to IT shows a successful status. The culprit is the hotel's login page. Her company uses a bootstrap server, an HTTPS endpoint that returns each user's configuration as JSON, and a `200` status alone is not enough. When the body is not a JSON object, Claude Desktop reports a parse error. That covers an empty body, an HTML page from a captive portal or a load balancer, and a JSON array. Administrators should check the same thing inside their own network: intermediate proxies must not rewrite the response, and the handler must send an object at the top level.